**The four reachability axes compared**

Default Attack Surface Reduction, stage 1 of the attack-surface-analysis skill in Anthropic's Claude Security plugin for Claude Code, has Claude classify each candidate (code reachable by default but unused by default functionality) along all four axes below. Shifting complex code one step along any axis is the goal, and making it entirely unreachable is better still.

| Axis | What it asks | Direction of improvement |
|---|---|---|
| Authentication | Can an unauthenticated attacker reach the code? | Pre-authentication to post-authentication |
| Interaction | Does reaching the code require any victim action? | 0-click to 1-click |
| Configuration gating | What configuration makes the code reachable? | Default configuration, then explicit opt-in only, then compiled out |
| Protocol session state depth | How far into a session must the attacker get? | First message, then only after negotiation, then only in a deep, established session |

Authentication depends on the developer's intention. Plenty of code is meant to be reachable before login, so the task is to find where that exposure was unintentional and move only that code behind authentication.

Configuration gating works in both directions. Code that is not explicitly enabled must be unreachable, and the enablement check has to run before any attacker input is parsed. Code that the shipped defaults switch on but default functionality never uses should move behind an explicit opt-in. When a component has no option that could gate it, adding one that defaults to off is part of the fix.

Protocol session state depth is treated as the weakest axis. Each state transition an attacker must legitimately drive does shrink the exposed surface, but state machines can often be driven cheaply, so the other three axes are preferred when available. It stays useful for ordering checks inside a pre-auth attack surface.